Looking up payroll details, reviewing QuickBooks Capital loans and checking peer lending benchmarks are all possible from Claude as fast read-only queries. When a change is needed, adding an employee and setting base pay are available as well. These payroll and lending features appear in the listing for the "[Retiring] Intuit QuickBooks" connector, which will be removed from the directory on Dec 22, 2026.